**Q: I'm setting up the OAuth app for a Zoom Mail integration. Which scopes are there, and which one lets me both send emails and save drafts?**

`mail:write` covers both, since it allows sending emails and creating drafts. A scope is a permission granted to the OAuth app, and the Zoom Mail reference in the partner-built Zoom plugin for Claude lists four for Zoom Mail. `mail:read` permits reading mailbox data, and `mail:write` handles sending and drafts. The other two are the admin versions: `mail:read:admin` gives admin read access, and `mail:write:admin` gives admin write access. An OAuth app with mail scopes is one of the prerequisites the reference sets for any Zoom Mail integration.